A lab manager keeps a home-made notes file of recalculated figures whenever his group vets a paper. It is hard to follow, and nobody can see how each number was reached.

Claude in Claude.ai can build an Excel audit workbook, a spreadsheet that documents every check in a statistical verification. After uploading the manuscript and its raw data and asking Claude to rerun the analyses, he asks for separate sheets for each analysis showing the calculations step by step, plus a summary sheet highlighting the issues to understand before relying on the work. He can specify the design too:

```
Make the spreadsheet well-designed and easy to navigate - professional
formatting, frozen headers, filtered columns, and clear notes explaining
what you found.
```

He should download and open the file, since the chat preview shows only the structure and the real workbook holds the working formulas.